**Q: I'm sketching my first Zoom Video SDK app for the Mac, and I assumed the SDK's events go straight to my views so they can redraw. Is that how the Zoom plugin draws it?**

No. In the macOS architecture from the partner-built Zoom plugin (in Anthropic's knowledge-work-plugins repository on GitHub), events take a route through the Session Coordinator, the component that sits between your AppKit/SwiftUI views and the SDK. The Zoom Video SDK for macOS emits a delegate/event stream, that stream flows back into the coordinator, and the coordinator then drives the view/window render state. The plugin's Mermaid flowchart expresses the path in three lines:

```
SDK --> Events[Delegate/Event Stream]
Events --> Coord
Coord --> Render[View/Window Render State]
```

Here `SDK` is the Zoom Video SDK for macOS and `Coord` is the Session Coordinator.